**How to place a file in the container with the Claude Messages API**

A request to the Claude Messages API (`POST /v1/messages`) can name a file to upload to the container by using a `container_upload` content block.

1. **Build the block.** Set `type` to `"container_upload"` and give the file's `file_id`. A `cache_control` value is optional.

2. **Put the block in a message whose role accepts it.** Entries in `messages` use the role `user`, `assistant` or `system`. User and assistant messages take `MessageContentParam` content, the type that includes `container_upload` among its blocks. A `system`-role message is narrower: its `content` is a string or an array of text blocks, so the upload block does not belong there.

3. **Add the instruction.** Consecutive `user` turns are combined into a single turn, so the instruction can sit in its own message:

```json
[
  {"role": "user", "content": [
    {"type": "container_upload", "file_id": "FILE_ID"}
  ]},
  {"role": "user", "content": "Summarize the uploaded file."}
]
```

4. **Know where the file lands.** Files uploaded through this block are available in the container's input directory.

5. **Set the `model` body parameter.** For a Sonnet model there are four values. `claude-sonnet-5-6`, `claude-sonnet-5-5` and `claude-sonnet-5` are each described as an efficient model for coding and agents. `claude-sonnet-4-6` has a different description, the best combination of speed and intelligence. The body also takes `max_tokens`, the maximum number of tokens to generate before stopping.